Before pulling a single document, Yuki, a consultant helping a manufacturer with SOX testing, has to describe the control and her plan for checking it. Her blank page needs headings.

The audit-support skill in Anthropic's finance plugin (knowledge-work-plugins repository) spells out the first two parts of a control test workpaper, the document recording the test. Control identification holds the control number or ID; a description of what is done, by whom and how often; the control type, which is manual, automated or IT-dependent manual; the control frequency; and the risk and assertion addressed, such as completeness or accuracy.

Test design follows with four items. Yuki writes the test objective, meaning what she is trying to determine, then step-by-step procedures, then the evidence she expects to see if the control is effective, and finally the sample selection methodology with its rationale.